Someone who has a set of notes and wants them made into an animated presentation, a pitch deck or slides for a workshop can find a Claude marketplace plugin described for that job. Print-ready documents are supported by the same plugin as well. Its name is Cue — Beyond Slides, and its marketplace page on claude.com carries an "Add to Claude" link.